**How to get a Zoom RTMS WebSocket connected and keep it open**

These steps follow the troubleshooting guide in the RTMS skill of the partner-built Zoom Plugin for Claude (repository anthropics/knowledge-work-plugins). They address three separate failures: a timeout, a rejected handshake and a connection that drops later.

**Step 1: Rule out a timeout.** A WebSocket connection that times out has three possible causes: network issues, a firewall that blocks WebSocket, or an expired server URL. Check network connectivity, confirm that the firewall allows WSS, and connect with a fresh webhook payload instead of a cached URL.

**Step 2: Sign the handshake correctly.** A handshake that fails with `status_code` 3 carries an incorrectly generated signature. Join the client ID, meeting UUID and stream ID with commas, compute an HMAC-SHA256 keyed with the client secret, and output hex:

```javascript
const message = `${clientId},${meetingUuid},${streamId}`;
const signature = crypto.createHmac('sha256', clientSecret)
  .update(message)
  .digest('hex');
```

**Step 3: Recheck four details if the signature is rejected.** The `clientId` must be the real client ID and not the app name. The `clientSecret` must be the correct one. The message must contain no extra spaces. The digest must be hex rather than base64.

**Step 4: Answer the heartbeat.** A connection that closes after about 60 seconds is not replying to heartbeat messages. Answer every `msg_type` 12 message with `msg_type: 13` and the same `timestamp`:

```javascript
ws.on('message', (data) => {
  const msg = JSON.parse(data);
  if (msg.msg_type === 12) {
    ws.send(JSON.stringify({
      msg_type: 13,
      timestamp: msg.timestamp
    }));
  }
});
```

The signaling connection times out after about 60 seconds, and the media connection after about 65 seconds.